**Smallest valid declaration of Claude's computer use tool**

*Minimal JSON to enable computer use in `tools`? And does `allowed_callers` need to be filled in?*

One key is enough on the Claude API:

```json
{ "type": "computer_toolset_20260801" }
```

`type` is the only required parameter of the four that the toolset entry accepts. The other three are optional: `configs` holds settings for individual member tools (actions such as `screenshot` or `zoom`), `cache_control` sets a prompt caching breakpoint, and `allowed_callers` takes `["direct"]` and no other value. The entry also follows the client toolset rules that it shares with the browser use toolset.

Check your model first. Claude Opus 4.7, Claude Opus 4.6, Claude Sonnet 4.6 and Claude Opus 4.5 support computer use only through `computer_20251124`, which requires a beta header.